Hana's mobile study app talks to an MCP server that builds quizzes in the background. After a student taps Discard, her code keeps checking the job every few seconds and holds its bookkeeping in memory until the server confirms that the job is dead.

The MCP Tasks Extension (SEP-2663, created 2026-04-27, Final) makes that wait unnecessary. A task is asynchronous work identified by a `taskId`. As soon as the client sends `tasks/cancel`, it MAY delete all state associated with the task. One example is the list of keys it has already answered from `inputRequests`, the field where the server lists requests that the client must fulfill. The client also need not poll `tasks/get` again to wait for `cancelled`, a status that is not guaranteed to arrive.

Hana now sends `tasks/cancel`, clears the record and stops her timer. The current MCP specification is authoritative for changes after the SEP was finalized.